# Code review: a PowerShell script that points Claude Code at an LLM gateway

The gateway team said that requests go to Claude Platform on AWS. The submitted script:

```powershell
$env:ANTHROPIC_BASE_URL = "https://llm-gateway.example.com/anthropic-aws"
$env:ANTHROPIC_AUTH_TOKEN = "sk-gateway-key"
$env:ANTHROPIC_API_KEY = "sk-gateway-key"
$env:CLAUDE_CODE_AUTO_COMPACT_WINDOW = "64000"
```

**Line 1.** Because the team named this provider, use its block in place of `ANTHROPIC_BASE_URL`:

```powershell
$env:ANTHROPIC_AWS_BASE_URL = "https://llm-gateway.example.com/anthropic-aws"
$env:ANTHROPIC_AWS_WORKSPACE_ID = "wrkspc_01ABCDEFGHIJKLMN"
$env:CLAUDE_CODE_SKIP_ANTHROPIC_AWS_AUTH = "1"
$env:CLAUDE_CODE_USE_ANTHROPIC_AWS = "1"
```

**Lines 2 and 3.** These are two credential sources. Claude Code flags that situation with a startup warning ending in `auth may not work as expected`, or `Auth conflict: Both a token (SOURCE) and an API key (SOURCE) are set` on older versions. The warning lists a step for each credential; follow the one for the credential you intend to use.

**Line 4.** The smallest value for `CLAUDE_CODE_AUTO_COMPACT_WINDOW` is 100,000 tokens. To avoid token limit `400` errors from a gateway with a reduced context, set it to the gateway's limit and keep `CLAUDE_CODE_MAX_OUTPUT_TOKENS` under the gateway model's output limit.

**Your question about capability variables.** The model configuration variables that declare what a model supports don't apply behind an `ANTHROPIC_BASE_URL` gateway. They are limited to provider configurations such as `CLAUDE_CODE_USE_BEDROCK` and `CLAUDE_CODE_USE_VERTEX`.

**Before merging.** Run `/status` and look for base URL and auth skipped rows under the provider's name, the way Google Cloud's Agent Platform shows `Vertex base URL` and `GCP auth skipped`. A corporate proxy adds a `Proxy` row. On Microsoft Foundry, the auth skipped row requires `CLAUDE_CODE_SKIP_FOUNDRY_AUTH`.